**I'm moving our identity provider to HTTPS for an upgrade of self-hosted Claude Managed Agents from 0.17.0. I assumed ownership follows the URL, so can I rename the issuer entry while I'm in there?**

Leave the name alone. The server records a resource's owner by two things: the issuer entry's `name` and the caller's subject, which is the ID that `subject_claim` selects. Keep the same provider, the same entry `name`, and the same subjects. If any of them changes, callers can lose access to their own resources or take over someone else's.

The HTTPS move is required for upgrades from 0.17.0 or earlier. Begin by checking that every caller has the same subject at the HTTPS address. If they don't, stop and follow the documentation that ships in the new release's archive.